Searching for setup steps written for her own product turns up nothing for the developer of a crop-disease advice app. She uses Claude Models on Google Cloud (Anthropic managed) and wants her company's Google Cloud KMS key to encrypt its data.

No separate procedure is needed. For customer-managed encryption keys (CMEK), Claude Models on Google Cloud (Anthropic managed) follows the same steps as Claude Platform. She needs the `roles/claude.admin` IAM role instead of Organization Admin, and she opens the Claude Console from Google Cloud.

On the Data retention page, she clicks **Add key** under **Encryption keys**, pastes the key's full resource name, and clicks **Verify**. She then selects a workspace, picks the key under **Encryption key**, saves and confirms. Attaching is permanent: the key can't be removed or replaced, and deleting it leaves data that Anthropic can't recover.